The rep-level pass rate is what a cell displays in the Claude API skill's hillclimb eval report when the metric is binary and `reps > 1`, meaning each case was run more than once. It is written as a percentage followed by counts, for example `67% (2/3)` for two passing repetitions out of three. Float metrics are not shown this way; their cells use `mean ± sd`, the mean and standard deviation.